**I set `"allowed_callers": ["code_execution_20260120"]` on a tool, so the Claude API guarantees it's never called directly. I can delete my direct-call handling, right?**

Keep it, because there is no such guarantee. In programmatic tool calling, where Claude calls your tools from code in a code execution container, `allowed_callers` controls how the tool is presented to Claude, and it is validated against `tool_choice`. It is not a hard API-level block on direct calls.

Claude is strongly guided to respect the setting, but your client should still be ready for a direct `tool_use` block, marked `"caller": {"type": "direct"}`, for any tool it defines. For the same reason, don't rely on `allowed_callers` as a security boundary.